publish-automation, one of the skills in the Workflow Builder for GoHighLevel plugin in the Claude marketplace, puts a GoHighLevel workflow live or takes it off. It acts only after a last check and a separate yes from the user. The plugin's listing says to use it when someone says publish, activate, turn on, launch or go live with an automation or workflow, or wants to pause one.